Fallback credit, the Claude Platform beta that discounts a retry on another model after a refusal, works on the Messages API alone. Managed Agents doesn't offer it, so redeeming a fallback credit token is not part of building on that product. When a turn is refused in Managed Agents, the application handles it separately, following Anthropic's "Refusals and fallback" guidance for refused turns.